The `base64` source type sends a PDF's bytes inside a Claude Messages API request. With the Python SDK, encode the file, place it in a user-message `document` block with `media_type` `application/pdf` and citations enabled, and follow that block with a `text` block holding the question:

```python
import base64
import pathlib

import anthropic

client = anthropic.Anthropic()

pdf_base64 = base64.standard_b64encode(
    pathlib.Path("/path/to/document.pdf").read_bytes()
).decode()

response = client.messages.create(
    model="claude-opus-5-6",
    max_tokens=1024,
    messages=[
        {
            "role": "user",
            "content": [
                {
                    "type": "document",
                    "source": {
                        "type": "base64",
                        "media_type": "application/pdf",
                        "data": pdf_base64,
                    },
                    "citations": {"enabled": True},
                },
                {"type": "text", "text": "Summarize this document."},
            ],
        }
    ],
)
```